Which workspace receives Managed Agents resources that carry no `provider` line? With Anthropic's Terraform provider on the Claude API, such resources belong to the default provider block, the one with no alias, and they go wherever that block's credential acts. At a terminal, that credential is normally the active `ant auth login` profile. Planning requires that target workspace to be in place beforehand.